The menu for a restaurant chain lives in one configuration file. A manager raised the soup price at noon, and a minute later the chain's agent on the Claude API overwrote the file with a version it had read that morning. The price change vanished. The agent had written the file with a shell command.

What the developer needs is a staleness check, a test of whether a file changed since Claude last read it. A dedicated `edit` tool can perform one and reject the write when the file has changed. Bash can't enforce that invariant, since the harness, the code that handles Claude's tool calls, sees only an opaque command string. The developer promotes file edits to an `edit` tool. The harness notes the file's state when Claude reads it, compares that state when a write arrives, and refuses the write on a mismatch.